**Q: I want to try a second approach with all my current context, but keep working where I am. Can Claude Code do that?**

That is what `/fork [prompt]` does. It copies the current conversation into a new background session while you carry on in the original.

```
/fork try rewriting the parser with a different approach
```

With a prompt like this one, the copy gets to work immediately. Run `/fork` with no prompt and the copy waits in agent view for its first one. There is one exception: when agent view is turned off, `/fork` starts a forked subagent, not a background session.